**Do users still have to restart after an egress allowlist change?**

*I remember that edits to `allowedEgressHosts` needed a restart of Claude Desktop on 3P.*

In Claude Desktop 20.3155.0 or later, usually not. A running app applies the changed list after its next configuration check, and open chats, tasks, and Code sessions use it from the next message.

Code sessions over SSH, in WSL, or with background work are an exception: they keep the old list until they start again. For that reason the app still asks the user to restart when you remove a host. Also, in a configuration from the Enterprise Admin Console or a bootstrap server, the new list waits for the restart if another changed setting needs one.